**I want to rebuild a Claude Code session from its Compliance API transcript, including the tool schemas and the reasoning between calls. Is there a parameter that adds those?**

Neither is in the data. Compliance API session transcripts never include thinking blocks (Claude's reasoning) or tool definitions. That holds for local sessions, which run on users' machines, and for remote sessions, which run in the cloud.

What you can rebuild is the visible exchange: user prompts, the assistant's text output, and tool calls with their results. You can see each `tool_use` input without the definition of the tool it called. Each `tool_use` input and each `text` entry in a `tool_result` is truncated to 10,000 bytes by default, or up to about 1 MiB each on request.